**Q: The closing-checklist skill says it's "self-updating". What does it update from?**

From other skills in the same plugin. Mode 2 is the self-updating part of the closing-checklist skill in the corporate-legal plugin of Anthropic's claude-for-legal repository, and it is triggered when an upstream skill produces a finding with a pre-closing action. It ingests three inputs:

- `diligence-issue-extraction` findings flagged for a closing action: a consent, shareholder vote, board resolution, regulatory filing, release, escrow mechanic or pay-off letter.
- `material-contract-schedule` items surfaced while building the schedule: change-of-control provisions, anti-assignment clauses and MFN triggers.
- Output from `deal-team-summary`, the exec-tier brief that aggregates extraction findings.

The first input reaches well past consents, covering any of the listed closing actions.